**Q: Waitlist signup page: can Email List Growth - Automations.app draft one, and what comes with it?**

It can, through the `email-signup-landing-pages` skill. The plugin's Claude marketplace listing says this skill drafts an email signup landing page for five purposes: a newsletter, a waitlist, a resource, a course or a campaign. The draft includes four elements: the copy, the layout, a thank-you page and measurement. A waitlist page drafted this way therefore covers what the visitor sees after signing up and how results are measured, as well as the wording.